**Q: Okay, so Claude files findings from production monitoring into a queue. Who deals with them, and does anything happen after we close one out?**

In Stage 6 of Claude Academy's AI-native SDLC playbook, the service owner or on-call engineer triages the queue of intent.md findings and routes product-facing ones to the product owner. Each finding gets one of three decisions: fix now, schedule or dismiss.

Dismissals are put to use: they tune the control bands, the ranges around a metric's normal level that trigger Claude, and help reduce noise. When a fix ships, you add an eval for the incident, following the playbook's continuous evals play, so that you are protected against such issues going forward.